Access Transparency events keep being recorded in the Activity Feed while the Compliance API is turned off, for an organization enrolled in Access Transparency. They are an exception to the general rule that activity is not recorded during an off period and can't be recovered afterward. The `org_compliance_api_settings_updated` activity, which logs the Compliance API being disabled in Claude Console, is exempt from the pause as well.